**What exactly is UKG Anywhere for Claude, and how does it get at our HR data?**

UKG Anywhere for Claude is a plugin listed in the Claude marketplace. Its purpose is to bring a company's HR and workforce data into Claude, and the connection runs through the UKG MCP server. The data it works with covers the employee directory, time off and accruals, pay statements, and the company's policies and published documents. Each of those areas is handled by a separate skill included in the plugin, so a question about an org chart and a question about a pay statement go to different skills, both working from the data held in UKG.